A math-proof checker switched to a deeper effort level at message twelve, using a per-message setting. Those early messages were later condensed, and the developer wonders which level now governs the session.

The level from message twelve is gone. On-demand compaction on the Claude API (beta `compact-2026-09-04`) replaces the summarized messages with a `compaction` block, and a per-message effort level set inside them is not carried over. Until some later message sets a level, turns run at the request's top-level `output_config.effort`. If the request sets none, they run at the model's default.

That leaves two ways to get the intended depth back after adopting the block. The application can set the level again in a later message, or it can give the wanted value in top-level `output_config.effort`.